# Review questions: side effects of managed MCP settings in Claude Desktop on 3P

These questions test assumptions about entries in `managedMcpServers`, where administrators of Claude Desktop on 3P define MCP servers.

**A remote server has `toolTimeoutSec` set to 60 and streams progress every ten seconds. Can a call last five minutes?**
No. The field is the longest Claude waits for one tool call to that server, and progress messages never push the deadline back.

**The same server shows a consent step mid-call. Does the clock pause?**
It keeps running. Whatever time the user spends signing in or consenting during the call is part of the limit, which is why such servers deserve a generous setting.

**A remote server takes over web fetch through `replacesBuiltinTools`. Which name do rules and hooks target?**
They are written on `WebFetch`.

**The organization has a `domain:` deny rule. What must the replacement tool add?**
Alongside a `domain:` deny or ask rule, the tool has to include `destination_url` in the structured content it returns.

**Will `allowedEgressHosts` restrict that server's fetches?**
No, and the sandbox will not either. The server alone determines what it reaches. Only one server may carry `replacesBuiltinTools`; otherwise web fetch turns off.

**A local (`stdio`) entry gets its `command` solely from the macOS block of `platformOverrides`. Are Linux users unaffected?**
Not entirely. The server runs only where a `command` exists, so it does not start on Linux and its `toolPolicy` is not applied there. It is nevertheless treated as a managed server on Linux: Claude Code discards the MCP servers that users add, and no second entry may reuse the name.